A large colored box with data dumped into it counts as retained placeholder formatting in a finished pitch deck. Such boxes are instructions from the template's task creator about what content to produce, and their appearance is not a model for how the result should look. Claude should remove them and put properly formatted content where they stood, filling in content before styling it to match the template. This guidance comes from the template population phase of the pitch-deck skill in Anthropic's anthropics/financial-services repository.